**Warn at call 15, stop at call 16**

To end a Claude API agent loop after 16 model calls and still get an answer, have the loop condition enforce the limit and add a warning one call earlier. Once 15 calls are done, a notice that the next call is the last gets attached to the results going back to the model:

```python
while len(calls) < desk_agent.TURN_CAP:
    ...
    if len(calls) == desk_agent.TURN_CAP - 1:
        results = [f"{r}\n\n{desk_agent.TURN_CAP_MESSAGE}" for r in results]
```

This Python pattern from the Claude Cookbook's desk agent is a turn cap (`TURN_CAP`) with a last-call message (`TURN_CAP_MESSAGE`).